`block.Input` on a tool call in the Claude Go SDK is a `json.RawMessage`, not a parsed value. To read the arguments, take the `anthropic.ToolUseBlock` variant of the block, get its raw JSON from `variant.JSON.Input.Raw()`, convert that string to bytes and decode it with `json.Unmarshal` into a struct whose fields have `json` tags.

```go
switch variant := block.AsAny().(type) {
case anthropic.ToolUseBlock:
    var in struct {
        A int `json:"a"`
        B int `json:"b"`
    }
    if err := json.Unmarshal([]byte(variant.JSON.Input.Raw()), &in); err != nil {
        log.Fatal(err)
    }
}
```